An employment lawyer or HR business partner who wants an offer letter checked, rather than written, has a skill for that in Anthropic's claude-for-legal repository. The skill takes the letter and reviews it without drafting one, and it goes over the hiring paperwork without deciding whether the person should be hired. That skill is `/hiring-review`, one of the workflows in the employment-legal plugin.